A technical writer who maintains a documentation repository notices that her coding assistant often runs shell commands just to read, search or edit files. She wonders whether anything was done to reduce that habit.

Two Claude Code releases worked on it. Version 2.1.21 improved Claude to prefer the file operation tools Read, Edit and Write over their bash equivalents `cat`, `sed` and `awk`. Version 2.1.31 then improved Claude Code's system prompts, the standing instructions given to the model, so that they more clearly guide it toward the dedicated tools Read, Edit, Glob and Grep instead of `cat`, `sed`, `grep` and `find`. The stated effect of the 2.1.31 change was reducing unnecessary bash command usage. An installation at 2.1.31 or later comes after both improvements.